Before building her own remote server for a genealogy app, a developer reads through the whole Model Context Protocol (MCP) specification and sketches a design that uses several of its features. She plans to attach the server to Claude through the Messages API without writing client code.

Her route is the MCP connector, in beta on Claude Platform, and it covers less than the full specification. Of the MCP feature set, the connector currently supports only tool calls. Other MCP features that her server implements are not supported through it.

She revises the design so that what the app needs from the server, such as searching parish records or fetching a family tree, is offered as tools. A request to a supported model such as `claude-opus-5-5` then lists the server in `mcp_servers` and enables its tools with an `mcp_toolset` entry in `tools`.